**Finding user details on a spend limit increase request**

To read a user's ID, name or email address from a spend limit increase request in the Claude API, look for an object whose `type` is `"user_actor"`. In the example response of the beta organization endpoint `GET /v1/organizations/spend_limit_increase_requests`, such an object carries `user_id` (for instance `user_01WxYzAbCdEfGhJkMnPqRsTu`), `name`, `email_address` and a boolean named `deleted`. Two fields of the request hold an object of this form: `actor` and `resolved_by`.